**Claude Cowork: system requirements**

Claude Cowork is a mode of the Claude desktop app, and it runs in that app on macOS or Windows. Anthropic's Claude Cowork product guide lists three system requirements. The first is the Claude desktop app itself. The second is a paid Claude subscription. The third is an active internet connection, which has to be available throughout the session.